The `clear_tool_uses_20250919` edit, the Claude API's tool-result clearing feature (beta `context-management-2025-06-27`), fires on the server when two conditions hold together: the context has grown past the `trigger` value, and more than `keep` tool uses are on record. At that point every tool result older than the most recent `keep` is replaced with a short placeholder, and the context size drops. With `trigger` at 30,000 input tokens and `keep` at 4, for example, the four newest results are left intact.